**One of our custom tools takes twenty minutes on our own servers. With async tools in Claude Managed Agents, does the runtime clock tick through all of that?**

It depends on the session's status. Session runtime accrues whenever the session is `running`. For a call that waits on your client, like this tool, no runtime accrues once nothing else is running and the session has gone idle. If other work keeps the session `running` during those twenty minutes, that time counts.

Waiting isn't free in every case, though. In a session with async tools (beta), the time in which the agent does nothing but wait for one of its scripts, or for a call that the server runs, is `running` time and accrues runtime.